`--verbose`, `--debug-file`, and `--debug` are the logging flags of `claude remote-control`, the server mode of Claude Code's Remote Control feature for using local sessions from another device. `--verbose` shows detailed connection and session logs. `--debug-file <path>` writes debug logs to the given file. `-d` or `--debug[=<filter>]`, which requires v2.1.282 or later, turns on debug logging for the server, optionally filtered by category. Pass a filter only in the `=` form.

```bash
claude remote-control --debug=bridge:api,bridge:work
```